**Code review flagged two lines in my TypeScript Managed Agents client and said to swap them. They both get awaited, so why would it matter?**

Order matters because the stream has no memory of what happened before it opened. For a Claude Managed Agents (beta) session, connect first and send second. Here `openStream` and `sendMessage` stand for helpers that open the SSE connection and send the user's message:

```ts
// Correct
const stream = await openStream(sessionId);  // opens SSE connection
await sendMessage(sessionId, text);
```

```ts
// Wrong
await sendMessage(sessionId, text);
const stream = await openStream(sessionId);
```

In the wrong version, the session can emit events between the two calls, and anything emitted before the stream opens never arrives on it. Awaiting each call doesn't close that window. You would have to list the session's events to read what was missed.